The obviousness screen of the invention-intake skill, in Anthropic's claude-for-legal ip-legal plugin, lists four red flags (🔴) that call for further investigation rather than a conclusion:

- Combining known elements in a predictable way, such as putting a known sensor on a known machine to measure a known thing.
- Routine optimization, where an existing parameter is tuned for better results.
- A design choice without functional advantage, meaning aesthetic, ergonomic or stylistic changes that leave the workings unchanged.
- "Obvious to try," meaning one of a small number of identified solutions with a reasonable expectation of success.